Setting a 20-minute request timeout in the Anthropic Go SDK is not enough to wait 20 minutes for response headers. Whatever value goes to `option.WithRequestTimeout()`, the default HTTP client gives up on headers after 10 minutes. Waiting beyond that point requires your own HTTP client in addition to the timeout. A plain `&http.Client{}` will do, and it is supplied through `option.WithHTTPClient()`:

```go
client := anthropic.NewClient(
	option.WithHTTPClient(&http.Client{}),
	option.WithRequestTimeout(20*time.Minute),
)
```